**Four beliefs that lead Claude API cost work astray**

*"The model with the lowest per-token price is the cheapest way to run my workload."* A token price covers only one input to the bill. What a team buys from the Claude API is finished work, so the number to minimize is cost per completed task. A model with a higher sticker price that reaches the answer in fewer turns can produce the smaller total.

*"If the cheap model fails, I have lost only a little."* A failed attempt is charged in layers. The tokens of the failed run are billed, the retry is billed on top of them, and the failure then costs whatever it breaks downstream. Because of this stacking, no cost decision is sound unless quality is read next to it.

*"Prompt caching is an experiment to switch on during a cost review and reconsider later."* Caching belongs to the free wins, the group of levers that lower spend without lowering output quality. It is applied early in a cost pass, ahead of any lever that exchanges intelligence for savings, and it stays enabled permanently afterward.

*"A free win has no downside."* The word "free" refers to output quality only. Batch processing is a free win in that sense, yet it adds more latency than any other cost lever. Re-running failed tasks at higher effort also lengthens the wait for a result. A project that answers for both its bill and its response time should therefore put seconds next to dollars whenever it reports the effect of a change.